Stitching aerial photos into a site map takes a drone survey firm's function a long while. The developer calls it straight from the loop that reads agent events, so every other request from the agent sits unread until the map is done.

Claude Managed Agents sessions created with `async_tools={"type": "enabled"}` let the agent keep working while calls run, and the Python client should match that. Keep one loop that only reads events and dispatches them. Each approval and each custom tool run (a tool your own code executes) gets its own `threading.Thread`, which sends its own reply with `events.send`.

```python
is_custom = event.type == "agent.custom_tool_use"
if event.evaluated_permission == "ask":
    threading.Thread(target=confirm, args=(event,), daemon=True).start()
elif event.evaluated_permission == "allow" and is_custom:
    threading.Thread(target=run, args=(event,)).start()
```

Here `confirm` is your function that decides and sends the approval, and `run` executes the tool and sends the result. Calls can overlap, so guard anything your tools share.